The `httpx2.alias_httpx()` pattern takes three statements, written as the very first lines of an application's entry point. It serves applications (not libraries) on the `anthropic` Python SDK 1.x, whose HTTP layer is `httpx2`, the maintained fork of `httpx`. After the third statement, the name `httpx` refers to the `httpx2` module, so `httpx.Client is httpx2.Client`.

```python
import httpx2

httpx2.alias_httpx()

import httpx  # now the httpx2 module: httpx.Client is httpx2.Client
```